"Manage your shipping without leaving the chat." is the tagline of one entry in claude.com's Claude marketplace. The company behind it is presented there as Europe's leading shipping platform, with 30,000+ merchants said to trust it. That entry belongs to Sendcloud, and its address is claude.com/marketplace/plugins/sendcloud-mcp.